Running out of capacity in Claude Code on a Max subscription can come from three limits: the five-hour session limit, the general weekly limit, or Fable's separate weekly limit. Continuing past any of the three while staying on Max means enabling usage credits, which Max's included monthly API credits can't pay for. A heavy coding sprint can instead be funded with API usage credits bought through a Claude Console account, and patient users can wait until limits reset. If it keeps happening, the upgrade to consider is the Ultra plan.